An open-source foundation pinned its weekly flaw scanner to Claude Fable 5.1 and has left it there, fearing that the newer version would strain a small budget.

On Anthropic's internal defect-search benchmark, Claude Fable 5.2 running alone both scored higher and cost less than Claude Fable 5.1 alone at each effort level, the setting that trades cost for intelligence:

| Effort | Score gain for Fable 5.2 | Cost versus Fable 5.1 |
| --- | --- | --- |
| `low` | 3.6 points | 32% less |
| `medium` | 3.8 points | 37% less |
| `high` | 6.1 points | 21% less |

These results come from one benchmark at the list prices of the time, and a newer model can raise or lower cost per task on other work. The maintainers should run both models on a sample of their own repositories at each effort level, record cost per task beside the score, and switch if Fable 5.2 wins there.